Intuit Developer, the Claude marketplace plugin for building and testing integrations with Intuit APIs, lists three app tools. All three begin with the same prefix, `Intuit_developer_app_`, and differ in their final word:

```
Intuit_developer_app_create
Intuit_developer_app_read
Intuit_developer_app_update
```

App setup is one of the onboarding steps that the plugin covers on the way to a first QuickBooks API call. No app tool ending in delete appears among the listed tools.